Trying to be thorough, a junior administrator added two rate rows for the same Amazon Bedrock upstream in his company's Claude apps gateway, one for `claude-sonnet-4-6` and one for `us.anthropic.claude-sonnet-4-6`. On restart, the gateway would not boot.

The cause is a duplicate in `pricing.overrides`, the list of per-model rates in `gateway.yaml`. Two rows for one upstream that name the same model fail boot, and the check includes two spellings of one built-in model. Both of his strings name Claude Sonnet 4.6, so they count as the same model.

Deleting one row fixes it. Keeping `claude-sonnet-4-6` is the simpler choice, because a built-in ID already covers the regional Amazon Bedrock forms that the spend meter prices as that model.